Given n test cases, each run R times in the baseline, a pass/fail eval for a Claude API prompt carries uncertainty of roughly `1/sqrt(n·R)`. That expression is an approximation for pass-rate metrics. The quantity it estimates is the half-width of the 95% confidence interval on the paired difference in the target metric, evaluated at the baseline's actual rep count and current case count. The name for this half-width is the eval's noise floor.